**Q: So when the operator types "approved, go ahead" into the chat, the commerce-agents merchant agent can apply the change?**

No, an approval typed into the chat sets nothing. In the reference merchant agent of anthropics/commerce-agents, the setting `require_host_approval` defaults to `True`. With that default, `apply_change`, the tool that performs the platform write for a staged change, succeeds only when the change id is in `MerchantSessionState.approved_change_ids`. Only host code writes to `approved_change_ids`. The approval has to come through a host surface, for example the portal's `/changes/{change_id}/apply` route, and a chat message cannot stand in for it.